# Side by side: two experiments in deferring tools on Claude Sonnet 5

On August 19, 2026, Anthropic ran a 20-issue triage job on Claude Sonnet 5 in two separate tests of deferred tools, three runs per configuration. Deferring means keeping definitions out of the loaded set, and the tests differ in what was deferred.

| | Catalog test | MCP connector test |
| --- | --- | --- |
| Added tools | Real definitions from public MCP servers, 7 to 502 tools in total | One public GitHub MCP server, no catalog |
| Deferred | Added definitions, marked `defer_loading` | The server's toolset |
| Tool search tool | Present when deferring | Not in the requests |
| Cost per run, loaded | $0.55 at 7 tools, $1.02 at 502 | $0.70 |
| Cost per run, deferred | $0.55 to $0.56 at every size | $0.56 |
| Saving | 45% at 502 tools | 20% |
| Correct out of 20 | 15 to 18 in every run | 17, 16 and 16 in both arms |

**Catalog test.** Prompt caching was on, and the bill still nearly doubled as loaded definitions grew. The agent's own two tools were always loaded and received every call. Since no run touched a catalog tool or the tool search tool, the result is the price of carrying definitions that go unused. It is not evidence about how well search retrieves a tool that a task needs.

**MCP connector test.** Here behavior changed with the setting. Each run with the toolset loaded called the server's `issue_read` tool 3 or 4 times, and no run with it deferred called any server tool. The 20% gap thus compares runs that used the server with runs that didn't, although their scores matched.